# Symptom: openssl verify doesn't print OK during an MCP tunnel CA replacement

**Applies to:** Claude Enterprise MCP tunnels on Helm or Docker Compose, after setup has run for a new certificate authority (CA).

**What the check tests:** whether the CA in `ca.crt` signed the stored server certificate, `tls.crt`.

**First response:** revoke nothing. Revoking a CA makes requests fail at once on any install that still depends on it, and they keep failing until an Owner adds the CA again or you replace it. The old CA is revoked only after a test tool call through the tunnel passes.

**Confirm that you ran the right variant.** On Docker Compose with a CA that setup created:

```bash
sudo openssl verify -no-CApath -no-CAstore -CAfile data/ca.crt data/tls.crt
```

On Docker Compose with a CA and key that you supplied, from the directory holding the new `ca.crt`:

```bash
sudo cat /path/to/mcp-tunnel/data/tls.crt | openssl verify -no-CApath -no-CAstore -CAfile ca.crt
```

On Helm, using your install's name if it isn't `mcp-tunnel`:

```bash
kubectl -n mcp-tunnel get secret mcp-tunnel -o jsonpath='{.data.tls\.crt}' | base64 -d |
  openssl verify -no-CApath -no-CAstore -CAfile ca.crt &&
  kubectl -n mcp-tunnel rollout restart deployment/mcp-tunnel &&
  kubectl -n mcp-tunnel rollout status deployment/mcp-tunnel
```

The `&&` operators mean that a failed check stops the chain before the restart. For your own CA, run this where the new `ca.crt` lives. For a setup-created CA, `ca.crt` must first be pulled from the same Secret's `{.data.ca\.crt}` field, and writing it replaces any `ca.crt` already in the current directory.

**Fix for a self-supplied CA:** correct any setup error, then repeat the step that issues the server certificate from the new CA. On Helm, that step includes recording the old Secret name from `certificates.caSecret`. Leave your original note as it is on the repeat.